`server_tool_results`, nested under `web_fetch.url_sources` in the `anthropic_beta_agent` resource of the Anthropic Terraform provider, decides which of the web_search and web_fetch tools' results contribute URLs that web_fetch may fetch for a Claude Managed Agents agent. It takes "all", which is the default, "none", or an `only` or `except` list. A name in either list must be "web_search" or "web_fetch". The following setting lets only web_search results contribute among those two tools:

```terraform
url_sources = {
  server_tool_results = {
    only = { tools = [{ name = "web_search" }] }
  }
}
```